**Describing to Claude when an image needs a closer look**

Text, numbers, lines and other details can be too small to read confidently when an image is viewed whole. The Claude Cookbook's Python zoom tool names exactly that situation as the time to use it. Its description also explains the mechanism: the requested region is cut from the full-resolution original and enlarged to fill the image budget, meaning the largest size within the image limits. A further zoom is suggested for even finer detail. All of this guidance is written in the docstring of the `zoom` function, which the Anthropic Python SDK's `@beta_tool` decorator reads to build the schema.